Placing an email subscriber in a group, or taking one out, is done from Claude with `assign_subscriber_to_group` and `unassign_subscriber_from_group`. The subscribers in a group are retrieved with `get_group_subscribers`. Four more tools handle the groups directly: `list_groups`, `create_group`, `update_group` and `delete_group`. Together these seven form the group tools of the MailerLite plugin for Claude.